The SonarQube plugin that SonarSource makes for Claude requires a SonarQube instance. Any of three kinds qualifies: SonarQube Server, SonarQube Cloud or SonarQube Community Build. One feature has a narrower prerequisite. Agentic Analysis, which runs SonarQube analysis automatically after each file edit, requires SonarQube Cloud with those features enabled in the organization's admin settings.